**A pilot customer is turned away from an app in development**

An early customer is invited to try linked billing before the app has been published. They can't link, they click the button leading back, and the app sees `error=access_denied` beside its `state` value. Publishing the app would solve it. For a Claude Platform OAuth app (beta) that should stay unpublished for now, the alternative is adding the person to the app's **Test users** list.